`tool_result_max_chars` belongs to chat messages in the Compliance API, where the default cutoff for connector `[Text from file ...]` entries is 10,000 characters. Those entries hold connector text that Claude, in some organizations, passes through a file. Remote session transcripts (Claude Enterprise only) use a differently named parameter and unit: each entry is truncated to 10,000 bytes unless you pass `tool_result_max_bytes=-1` to get more.